A queue worker that translates app-store reviews should pause when the company's reserved Claude API capacity runs low and resume once it resets. Today it sleeps for a fixed sixty seconds.

The reserved capacity is a Priority Tier commitment, and the API reports its state. When a request uses `service_tier="auto"` with a model that has a Priority Tier commitment, the response carries six headers:

```text
anthropic-priority-input-tokens-limit: 10000
anthropic-priority-input-tokens-remaining: 9618
anthropic-priority-input-tokens-reset: 2025-01-12T23:11:59Z
anthropic-priority-output-tokens-limit: 10000
anthropic-priority-output-tokens-remaining: 6000
anthropic-priority-output-tokens-reset: 2025-01-12T23:12:21Z
```

Input and output each have a limit, a remaining count and a reset timestamp. The worker can watch both `-remaining` values and wait until the matching `-reset` time. Service tiers are legacy, and these commitments are no longer available for purchase, so this applies only to organizations that already hold one.